**Just installed the law-student plugin from claude-for-legal. What do I run first?**

Start with the cold-start interview:

```
/law-student:cold-start-interview
```

This first run of Anthropic's Law Student Plugin is an about-you interview combined with a materials intake. It focuses on you as a student, not on an organization. It asks about your classes, your bar jurisdiction, your learning style (drill-me versus explain-to-me), and the study materials you have. After that, every other skill in the plugin follows the same invocation pattern, `/law-student:<skill-name>`, as in `/law-student:study-plan` or `/law-student:irac-practice`.